Marek maintains an open-source library in his spare time and often has Claude change several files in one sitting. He would like risky code flagged before it lands in a file, since finding it afterwards means reading back through the changes and undoing them.

The Security Guidance plugin, listed in the Claude plugin marketplace, checks code at that earlier moment. It includes a security reminder hook, a piece of automation that fires when Claude edits files. The hook intercepts three operations: Write, Edit, and MultiEdit. It scans the code in those operations for dangerous patterns before the changes are applied. When Claude goes to modify one of Marek's files and the code contains a potentially unsafe pattern, such as a call to `eval()`, the warning from Security Guidance reaches him ahead of the edit.